**GET to discover tools, POST to call them**

Independent, stateless requests define one way a Claude Code plugin can work with a Model Context Protocol (MCP) server. Available tools are discovered with a GET. A tool is then invoked by sending a POST that includes its name and parameters, and the server replies in JSON with either results or errors. The mcp-integration reference in the plugin-dev plugin gives this as the request/response flow for the HTTP (REST API) server type.